**Why is an optional field missing from Claude's JSON when the input has it?**

*Claude Haiku 5.5, structured outputs. The text plainly includes notes, yet `notes` is sometimes absent and nothing errors.*

```json
{
  "type": "object",
  "properties": {
    "notes": { "type": "string" },
    "name": { "type": "string" },
    "email": { "type": "string" },
    "age": { "type": "integer" }
  },
  "required": ["name", "email"],
  "additionalProperties": false
}
```

Property order explains it. On models versioned 5.5 or lower and on Claude Mythos Preview, Claude follows the sequence in your schema, for required and optional properties alike. It may skip an optional one, and after writing a later property it can't return. Your optional `notes` sits first, so once Claude begins with `name`, the output can no longer contain `notes`. The request succeeds anyway.